Two founders of a startup are naming the metadata keys their MCP tools will attach to messages. One suggests `com.mcp.tools/`, because it sounds descriptive; the other prefers `com.example.mcp/`, built on their company's domain.

Only the second choice is available to them. In the Model Context Protocol (MCP) specification 2026-07-28, a key in the `_meta` metadata field may start with a prefix of dot-separated labels ending in a slash. Any prefix whose second label is `modelcontextprotocol` or `mcp` is reserved for MCP's own use. That makes `io.modelcontextprotocol/`, `dev.mcp/`, `org.modelcontextprotocol.api/` and `com.mcp.tools/` all reserved.

The test looks at the second label only. In `com.example.mcp/`, the second label is `example` and `mcp` comes third, so the prefix is not reserved. The founders can keep the word `mcp` in their prefix as long as it is not in second position.